Commands in a Python Agent SDK session can run unsandboxed even though `"enabled": True` is set. This happens by default when the sandbox fails its startup check: execution continues and a warning goes to stderr. Code ported from the TypeScript SDK should account for the difference, because there `failIfUnavailable` defaults to `true`. In Python, add `"failIfUnavailable": True` to stop the run.

```python
from claude_agent_sdk import ClaudeAgentOptions

options = ClaudeAgentOptions(sandbox={"enabled": True, "failIfUnavailable": True})
```